Work that is multi-step or high-stakes, with strategy and planning or data analysis as Anthropic's examples, is the kind of complex work that Claude Enterprise's model router sent to Claude Opus 5.5 when it launched on December 14, 2026. Anthropic cautioned that its matching of models to tasks may not stay the same. In the model picker, the router that makes this assignment is labeled Auto.